The likely-causes list sits directly under “Couldn’t verify access” in Claude Platform's Verification Portal when you link a cloud account. Use it once waiting a minute and clicking **Try again** has failed to clear the message. Go through those causes first, and turn to the AWS-specific or Azure-specific checks only if none of them fits. If you need another look at the setup while you investigate, click **Back to instructions**.